Linking a cloud account in the Enterprise Frontier Safeguards (EFS, in beta) application can prompt a question from Anthropic's Verification Portal: is the account for internal use or for customer use? A company that uses Claude through a software vendor and applies from that vendor's link should know the answer for each account before reaching this point, because a later change to the answer can take a support request.